Ravi preloaded a formatter plugin into his Docker image and pointed Claude Code to the directory, yet the plugin never loads. The directory is a plugin seed, set through `CLAUDE_CODE_PLUGIN_SEED_DIR`, and being in a seed doesn't enable a plugin.

Each seed plugin he wants loaded needs an `enabledPlugins` entry, either in managed settings or in the repository's `.claude/settings.json`:

```json
{
  "enabledPlugins": {
    "code-formatter@your-marketplace": true
  }
}
```

To verify, Ravi runs `claude -p` with `--output-format stream-json --verbose` inside the image and reads the `init` event. Its `plugins` list gives a `path` for every loaded plugin. When the seed is working, that path falls under the seed directory, for example `/opt/claude-seed/cache/your-marketplace/code-formatter/1.0.0`.